A key with the right scopes can still receive a 403 `permission_error` when deleting a project in the new projects experience (`DELETE /v1/compliance/apps/projects/{project_id}`) or one of its files (`DELETE /v1/compliance/apps/chats/files/{claude_file_id}`) through the Claude Compliance API. In that case the compliance settings of an organization may be the cause. Message text differs between project and file deletes, so a handler should look for `organization_compliance_restricted` or `organization_requires_own_api_key` in `error.details.error_code`.